**Q: I'm new to OAuth. What stops someone who grabs the authorization code from trading it for a token in an MCP flow?**

PKCE is the required defense. An attacker who gets the authorization code from an authorization response can try to redeem it for an access token or misuse it in other ways. With PKCE, the client creates a secret verifier-challenge pair, which ensures that only the original requestor can exchange the code for tokens. This helps prevent authorization code interception and injection attacks. The Model Context Protocol (MCP) authorization specification, version 2026-07-28, puts two duties on MCP clients: they MUST implement PKCE according to OAuth 2.1 Section 7.5.2, and they MUST verify that PKCE is supported before proceeding with authorization.